The technical design for a school's timetable tool is agreed, and the developer in charge wants the server side and the browser side built at the same time without drifting apart. In Harness Loop by Thinh Le, a plugin in the Claude plugin marketplace, this is the job of the harness-write skill, stage 3 of the Harness loop. Its listing says to use it when implementing slices from a settled technical design, so the design has to be settled first. The skill builds against the recorded contracts, with one builder per area working in parallel, and it records the as-built contract. For her project, that means one builder on the server area and another on the browser area, both following the same recorded contracts. Review and verification follow as stages 4 and 5.